**Got a 503, yet there's an access activity. Surely only successful reads are logged?**

*My call to the Compliance API Security posture endpoint came back as `overloaded_error` with `posture_evaluation_failed`. No data returned, but a `compliance_api_accessed` activity exists for it.*

That is expected, because success isn't the condition. With a key for the parent organization, or a key for a single organization on Claude Enterprise, a request to `GET /v1/compliance/organizations/{organization_id}/security_posture` records the activity when it passes the key, scope and version checks and has no query parameter. From there it is recorded whether the request succeeds or fails. So the activity doesn't prove that results were delivered. For this 503, wait for `retry-after` and retry; if it recurs for one organization on later runs, contact Anthropic support once.